**Deciding what skills and plugins users can add in Claude Desktop on 3P**

To control whether users can create their own skills in Claude Desktop on 3P (third-party), use `skillCreationEnabled`. User-added plugins are allowed through `userPluginUploadsEnabled`, and user-added plugin marketplaces have the separate key `userPluginMarketplacesEnabled`. Security scanning of skills and plugins is managed by `skillScanningEnabled`, while bundled skills and workflows are disabled with `disableBundledSkills`. The five settings fall under Capabilities and can be used in Admin Console deployments as well.